**Q: I figured cma-sandboxes would bundle the Agent Sandbox controller and the SandboxTemplate resource type. Do I really have to install those myself?**

Yes. The cma-sandboxes Helm chart in anthropics/anthropic-cli installs neither the Agent Sandbox controller nor its resource types. The chart does create a SandboxTemplate and a SandboxWarmPool named `cma-sandbox`, but the controller and the type definitions are prerequisites that the operator provides before installing the chart.

There are two ways to provide them:

- the GKE add-on, or
- the upstream Agent Sandbox controller together with its extensions.

If you take the upstream route, include the extensions as well as the controller. Once one of these is in place, along with the chart's other prerequisites, you can run `helm install`.